**Reviewing a cleaned prompt before sending**

A chance to look over a cleaned version of the prompt before it went out was part of what Claude Code added on September 18, 2026. The cleanup stripped characters that a reader cannot see, specifically invisible Unicode formatting and tag characters. Both steps, removal and review, came from the prompt handling improvement in version 2.1.277.